**`listWebinarTemplates` and `webinarTemplateCreate`**

`listWebinarTemplates` and `webinarTemplateCreate` are the two webinar template operations in the Zoom Meetings API. They share one per-user path and differ only in HTTP method: the first returns the list of webinar templates, the second creates a webinar template. The Zoom plugin in Anthropic's knowledge-work-plugins repository records them in its Meetings endpoint inventory, relative to `https://api.zoom.us/v2`.

```
GET  /users/{userId}/webinar_templates  listWebinarTemplates
POST /users/{userId}/webinar_templates  webinarTemplateCreate
```